Where auto mode's safety check is unavailable, actions in the Claude Agent SDK for TypeScript are refused unless the app routes them to its `canUseTool` callback. That routing is meant only for apps in which a person gives the answer. Release 0.3.339 provided the option that turns it on, named `askWhenAutoModeCannotCheck`.